Message Batches, the groups of Messages requests that the Message Batches API processes asynchronously, offer no edit or update step after submission. A change means canceling the batch and creating a replacement. In the Python SDK the cancel call looks like this:

```python
client = anthropic.Anthropic()

message_batch = client.messages.batches.cancel("msgbatch_01HkcTjaV5uDC8jWR4ZsDV8d")
print(message_batch)
```

Cancellation might not be immediate. The batch first shows a `processing_status` of `canceling` and reaches `ended` once the cancellation is finalized.